Between deliveries, a courier named Tunde checks his investments in short breaks. He wants to see how much is in his account, what he holds and what a stock costs right now, and he does not want to jump between apps to find out. The Webull plugin for Claude covers these questions in a single conversation. Once his Webull account is connected to Claude, he can ask about account balances, positions and real-time quotes. The same chat handles historical price bars, K-line charts, futures and options data, analyst ratings and price targets. He can also manage his watchlists there. According to the Webull listing in the Claude marketplace, all of this happens without leaving the chat, which is the point that matters on a ten-minute break.